**Q: I'm new to connectors. If Claude uploads a user's file to my storage, how does the storage know that the request is allowed?**

The URL itself proves it. With the experimental `io.modelcontextprotocol/files` extension, your MCP server returns a target, the object that tells Claude where to send or get one file. Give its URL built-in authorization, such as a short-lived signature, and set the target's `credentials` field to `"omit"`.

If you sign with temporary credentials, such as a cloud role's, they must last at least as long as the URL does. Anyone who has the URL can use it until it expires, so scope each URL to one file and one direction: its upload or its download. A URL on your MCP server itself has a second option, `"include"`, with separate rules.